# Threat table: paths out of a Claude Managed Agents sandbox

Prompt injection means instructions that someone plants in content an agent reads. In Claude Managed Agents (beta), such an injection could move files out of the sandbox by way of any host the sandbox can reach. The table pairs each path with its control.

| Path | Where it applies | Control |
| --- | --- | --- |
| A broad entry in `allowed_hosts` | `limited` cloud environment | List only hosts you operate or trust. Avoid `*.` wildcards and shared-hosting domains where anyone can publish. |
| An MCP server's host on that list | `limited` cloud environment | List it only for a server you operate or trust, because sandbox code can reach every listed host. |
| A shell command that uploads to an allowed host | Cloud agent that keeps `bash` | Set the permission policy of `bash`. The environment permits any operation to an allowed host, uploads included. |
| Traffic from the sandbox itself | Self-hosted sandbox | Set equivalent limits in your own firewall. |
| MCP servers | Self-hosted sandbox | The firewall does not limit them. Review those the agent declares and any your application sets for a session. |
| Web search and web fetch | Self-hosted sandbox | They run on Anthropic's servers, beyond the firewall. Use their domain lists. |

The second row arises from a check. With `allow_mcp_servers` off, session creation is rejected when an MCP server's host is missing from `allowed_hosts`. The check repeats whenever a session update changes `mcp_servers` (Java and PHP `mcpServers`, C# `McpServers`, Go `MCPServers`), so each server the agent uses puts one more host within the sandbox's reach.